**Q: I'm new to these templates, so bear with me. Once Anthropic's Meeting Prep Agent is deployed as a managed agent, what actually gets it going before a client meeting? And is there anything I can look at to see how it gets triggered?**

The Meeting Prep Agent managed-agent template in the anthropics/financial-services repository is typically kicked off from a calendar event, and the thing that does the kicking is your firm's own workflow engine. That fits its purpose, which is to produce a briefing pack before every client meeting. For examples, open `steering-examples.json`, the file that holds the template's example steering events. Every managed-agent template in the repository ships with a `steering-examples.json` file, along with a per-agent README that covers its security tier and handoffs.